To get Claude reviewing pull requests as quickly as possible, ask someone who holds the Owner role in your Claude organization to do two things: turn on the managed review service and pick which repositories it should review. That managed option is called Code Review. Of the two ways to install Claude's PR review, the other being the claude-code-action in a team's own CI, Code Review is the quicker one to get going.